**Saved a cursor, added one more user to the filter, resumed, and got a 400. Recoverable?**

Not with that cursor. The Claude Enterprise Spend Limits API ties each pagination cursor to the filters that issued it. Changing `user_ids[]`, `period[]`, `status[]` or `actor_ids[]` while passing an old cursor returns a 400 with "cursor does not match current query parameters". Discard the cursor and start again from the first page with the new filter set.

When you rebuild the query, list several values by repeating the bracketed parameter name once per value:

```text
user_ids[]=user_01AbCdEfGh&user_ids[]=user_01JkLmNoPq
```